If your shell can't find Claude Code's `claude` executable, a plugin install from the command line fails for a reason unrelated to plugins, and the remedy is to check your PATH before retrying `claude plugin install ...`. The symptom is `claude: command not found`. Windows phrases it as either `'claude' is not recognized as an internal or external command` or `'claude' is not recognized as the name of a cmdlet`.